**Two apps, two ways to shrink the history**

Raj maintains two Python programs for a property manager: an agent that works through maintenance requests with tools, and a plain chat where tenants ask questions. Both accumulate long histories.

Each needs context compaction, which swaps history for a summary, but by different routes, as the Claude Cookbook (November 2025) described. The agent can use `tool_runner` in the Anthropic Python SDK (0.74.1 or later):

```python
compaction_control={
    "enabled": True,
    "context_token_threshold": 5000,
}
```

Compaction then triggers automatically at the threshold, and the SDK handles the summary request and replaces the messages. The 5,000 figure was a demonstration value; the default is 100k.

The tenant chat is user-driven and has no tools, so Raj implements the threshold check, makes the summary API call with `client.messages.create`, and replaces the message list himself. For Claude Opus 4.6, the Cookbook recommended server-side compaction instead.